**Help desk ticket: "I can see Tunnels, so can my API app use one?"**

*Reported by Tomasz, platform engineer:* We run a private Model Context Protocol (MCP) server for inventory lookups. Our Owner says claude.ai already shows her a **Tunnels** page with one tunnel on it, marked **Beta**. I want my Messages API service to call the server through that tunnel. Can you switch it on?

*Reply from IT:* There are three separate issues here.

First, the tunnel in claude.ai is the wrong kind for your service. A Claude Enterprise MCP tunnel exists so that members can use a private MCP server in claude.ai, where it is added as a custom connector. Code that calls the Messages API, or an agent on Claude Managed Agents, needs a separate MCP tunnel on Claude Platform.

Second, the **Beta** badge tells us that the existing tunnel dates from the claude.ai research preview. Two other signs mean the same thing: the words **Beta token** on the tunnel's page, or a missing **Connect tokens** section. Any one of the three is enough.

Third, seeing the page doesn't prove that we have access. Normally **Tunnels** shows up in **Organization settings** for members with the Owner or Primary Owner role once Anthropic has granted access. Research preview organizations like ours had the page already, and we still have to request access before upgrading.

IT can't switch anything on, and neither can an Owner. Anthropic enables Claude Enterprise MCP tunnels one organization at a time, and a request to our Anthropic account team is the only route. It requires the Enterprise plan, and some compliance configurations exclude tunnels. The request must carry our organization ID, which is listed under **Organization settings > Organization and access**.